Every quarter, a bike-share operator's job pushes a new fleet-tracking token to the login that the same job created last spring. The developer assumes that anything the job created stays under its control.

The Claude Tag API (beta, Claude Enterprise organizations only) makes no such promise. The login is a credential in a Claude Tag Bundle, and the API can rotate its secret only while the credential isn't read-only. If someone changes it in claude.ai, for example by adding a limit on HTTP methods, it can become read-only even though the API added it. From then on, an update returns `400` with `credential_read_only`.

The job should first send `GET /v1/organizations/claude_tag/bundles/{bundle_id}/credentials/{credential_id}` and check `read_only`. When it's `true`, the job skips the update and alerts a person, who changes the credential in claude.ai.